After an offsite, a workshop facilitator named Leila has notes sorted into what is going wrong, what people suggested and what happens next. She would like those notes to become a visual board in Zoom.

The matching tool on the Zoom Whiteboard MCP server is `create_a_whiteboard_for_brainstorming`. It creates a whiteboard from brainstorm inputs such as problems, ideas and next steps, which are the three piles Leila already has.

One step comes first. The Zoom plugin, a partner-built Claude plugin in Anthropic's knowledge-work-plugins repository, lists this tool in its Whiteboard MCP guide as available on the Whiteboard MCP surface and says to validate its request schema before use. That means confirming what shape of input `create_a_whiteboard_for_brainstorming` expects before Leila's notes are submitted to it.